Aarash Heydari, infrastructure engineer at Perplexity, said in Anthropic's customer story: "Claude has consistently demonstrated a remarkable capacity for reasoning and provides well-balanced answers." He added, "Our users like the tone in which Claude delivers responses." At the time, Perplexity, a conversational answer engine, was using Claude 3.5 Sonnet, Claude 3 Opus and Claude 3 Haiku across its free and paid versions.